Owen inherited the email duties at a running-gear shop on Wix. He wants a greeting for new subscribers, a reminder for unfinished carts, a follow-up after purchase and a message for lapsed customers. He also suspects that a previous employee left overlapping sequences behind.

The `wix-stores-email-automations` skill covers this planning. It is included in the WiX Stores Sales & CRO - Automations.app plugin, listed in the Claude marketplace. The skill plans permission-based Wix Stores welcome, abandoned-cart recovery, post-purchase and win-back flows tied to a storefront URL, the same four kinds that Owen has in mind. Its description says to use it for Wix Automations triggers, delays, exits and duplicate-flow QA. The first three are parts of each flow that Owen has to define, and the duplicate-flow QA applies to his suspicion about overlapping sequences.